Code sessions in WSL started using the proxy named by `egressProxyUrl` or `egressProxyPacUrl` in Claude Desktop v20.24353.0, released 2027-01-05. The change came with a step to take ahead of time: where the proxy inspects TLS, its certificate should be installed in the WSL distribution before updating.